**Plugin (Claude Desktop, Claude for Government)**

A plugin in Claude Desktop for Claude for Government is a package that adds capabilities to Claude in a single step. The capabilities it can bring include skills, slash commands, sub-agents, and hooks. Because these pieces come bundled together, a user who installs one plugin gains what it contains in that one action, whether the package holds a single kind of capability or several kinds.